A studio ships the same collaboration product on phones, Macs, and inside a game engine, and each platform team has drifted into its own sign-in code and library versions. The technical director wants them aligned.

The use-case index of the `zoom-general` skill, in the partner-built Zoom plugin for Claude (anthropics/knowledge-work-plugins), has two native multi-platform delivery guides that standardize delivery with shared auth and version controls. They differ in the engine they cover. "Native Meeting SDK Multi-Platform Delivery" covers Android, iOS, macOS, and Unreal. "Native Video SDK Multi-Platform Delivery" covers Android, iOS, macOS, and Unity. So the Unreal build points to the Meeting SDK guide, while a Unity build points to the Video SDK guide.

For cross-platform mobile frameworks there are separate entries: "Flutter Video Sessions" builds Video SDK sessions in Flutter mobile apps, and "React Native Video Sessions" builds custom video sessions in React Native.